`token_file` and `approle` are two of the HashiCorp Vault login methods on a self-hosted Claude Managed Agents server with `secret_store.type: hashicorp_vault`. The third is `kubernetes`, and exactly one may be set. `secret_store.token_file` points to a file containing a Vault token, which a separate process such as Vault Agent keeps current. AppRole needs both `secret_store.approle.role_id`, the ID of the role to log in as, and `secret_store.approle.secret_id_file`, the path of a file with that role's `secret_id`. Its mount location, `secret_store.approle.mount_path`, is `approle` by default.